Signing in to other apps with Claude creates a link between an app and the Claude account used to sign in. On Team and Enterprise plans, that link belongs to the user and not to the organization. Removing the user from the organization doesn't unlink the apps they signed in to. The feature is in beta.